Claude Duet uses the same saved logins as Claude, meaning the website usernames and passwords you stored so Claude can sign in for you. When a login is set to "Always allow," Claude Duet can sign in without asking after you send it a message, including in tasks it starts for you. It may still ask you to approve a sign-in. Saved logins don't work in the Android and Windows apps, and they're in beta, rolling out gradually on Pro, Max, and Ultra plans in the US.